Code graders in the commerce-evals skill (commerce-builder plugin, anthropics/commerce-agents) score every `expected` key except `rubric`. They read the events a turn yields, from `commerce_common/streaming.py`: `tool_call` names and arguments; `tool_result` events whose `status` is `blocked`, with the gate given in `reason`; `ui` component names; the last `cart_update` or `change_update`; and the text of the reply. The `rubric` key goes to a judge instead.